**The optional members: `javascript_exec`, `file_upload`, `read_console`, `read_network`**

These four members of the Claude API's browser use tool are disabled by default. `javascript_exec` and `file_upload` are off because they widen what a manipulated page could make Claude do. `read_console` and `read_network` are off because not every browser automation stack can supply those logs, and because they widen what page-controlled content reaches Claude. Enable one only when your executor (the code running the calls) implements it and the task needs it:

```json
{
  "type": "browser_toolset_20260801",
  "configs": { "file_upload": { "enabled": true } }
}
```